SEP-985, a Final Model Context Protocol (MCP) proposal created on 2025-07-16, assigned different obligations to clients and servers for locating OAuth 2.0 protected resource metadata. Its text for the MCP spec read:

```
Clients MUST interpret the WWW-Authenticate header, and fallback to probing for metadata if not present.
Servers SHOULD return the WWW-Authenticate header
```

The client's duty was mandatory and the server's was recommended. SEP-985 is kept as a historical record, and the current MCP specification and changelog are authoritative.